**Can someone walk through a concrete case? My repo is `shop/`, I start Claude Code in `shop/api/`, and there are CLAUDE.md files all over. What loads when?**

Claude Code loads these instruction files at two different moments. At launch, three files come in, highest directory first:

1. `shop/CLAUDE.md`, the repository-wide instructions
2. `shop/api/CLAUDE.md`, the instructions for your working directory
3. `shop/api/CLAUDE.local.md`, your personal notes

A file below the working directory waits. `shop/api/tests/CLAUDE.md` isn't part of the launch set; it loads only after Claude reads, writes, or edits another file in `tests/`. If Claude never works with a file in that folder during the session, those test instructions aren't loaded.